**Q: I've only built five of the browser actions so far. If Claude's browser use tool asks for one I haven't written, can I quietly ignore it?**

Don't drop it. The browser use toolset (`browser_toolset_20260801`) gives Claude 27 member tools by default, and the Claude API rejects the next request if any call lacks a result. When Claude names a member your code doesn't implement, or one you disabled, answer that block with an error result:

```json
{
  "type": "tool_result",
  "tool_use_id": "toolu_01FkP8rTz6uYh2mNq4LsXw7v",
  "toolset_name": "browser",
  "content": "Error: Unknown or unimplemented member: key",
  "is_error": true
}
```

A simple approach is to have your dispatcher raise an error for unknown names and convert it into a result like this one. Treat it as a failure in the turn, so later calls are skipped but still answered.